**`client_app` (Claude Agent SDK for Python)**

`client_app` is a `ClaudeAgentOptions` field of type `str | None`, and it defaults to `None`. The string you give it is your app's identifier in the User-Agent header, with `"my-app/1.0.0"` as a typical form. The option requires Python Agent SDK 0.2.181 or later.

```python
from claude_agent_sdk import ClaudeAgentOptions

options = ClaudeAgentOptions(client_app="my-app/1.0.0")
```